**Q: My Code session in WSL now shows "Allow for this session" on MCP tool prompts. Where did "Always allow" go?**

On a third-party (3P) deployment of Claude Desktop, check whether your configuration sets `mcpPersistentAlwaysAllowEnabled` to `false`. Version v2.42304.0 (2026-10-15) extended that setting to Code sessions on the device, in WSL, and over SSH. When it is `false`, MCP tool prompts in those sessions offer "Allow for this session" in place of "Always allow". Scheduled tasks are affected too: they offer no lasting approval unless `mcpScheduledTaskApprovalLifetimeDays` is one day or more. With a lifetime of at least one day, scheduled tasks can still offer lasting approval.